**Q: I police file searches with Bash rules. Does that cover Code Mode?**

Not fully. In Claude Code's experimental Code Mode, Claude writes JavaScript that makes tool calls, and by default that code can search files with the `Grep` and `Glob` tools without running any `Bash` command. Your `Bash` rules and hooks don't see those searches, so add the same kind of check for both tools.

For a hook, use the matcher `Grep|Glob` and read the tools' input, such as `pattern` and the optional `path`. For rules covering the whole tool, add `Grep` and `Glob` to your `ask` rules to require approval, or to your `deny` rules to remove both tools. This requires approval:

```json
{
  "permissions": {
    "ask": ["Grep", "Glob"]
  }
}
```